`otlpContentCapture` is a managed configuration key that chooses, per device, which content Cowork's OpenTelemetry events carry (monitoring is on Team and Enterprise plans). An admin deploys it with a device management tool to the managed configuration location for each operating system, and it takes effect when Claude Desktop restarts. To list no content, set the value to an empty list, written as the two characters `[]`. An empty string doesn't work for this, because Claude Desktop reads it as if the key weren't set.